The Rate Limits API and the Usage and Cost Analytics API (beta) give programmatic access to account information on Claude Models on Google Cloud (Anthropic managed). The first reads the organization's rate limits, and the second queries usage and cost data. Both use the base URL without the workspace. Of the three predefined IAM roles, only `roles/claude.admin` allows the usage and cost calls. The Claude Console presents the same kinds of information on the **Rate limits** page (`platform.claude.com/spending/rate-limits`) and on the **Usage** and **Cost** pages.